**Q: I look after a big Brightcove video library, and a colleague told me the Claude plugin can only look things up, not change anything. Is that how it works?**

A: No, the Brightcove MCP server, which links Claude to a Brightcove account, can change content as well as find it. From Claude, you can search, create and update videos, playlists, folders, labels and custom fields. You can also start ingests and monitor them, and manage captions, audio tracks and metadata. According to the Brightcove listing in the Claude marketplace, tools that change or delete data are marked as destructive, so the assistant asks for your confirmation before it runs them, while read-only tools run immediately.